Rewriting the system prompt or tool list in a running Claude API conversation changes the prefix and loses the prompt cache. Most such changes can be appended instead, on models that support the relevant form. To give new instructions, add a message with `role: "system"` to `messages`. To alter the available tools, send a `tool_addition` or `tool_removal` block. For a note meant to be temporary, use a turn-scoped reminder with `clear_at`.